**Q: I'm reading Anthropic's commerce-agents repo and can't find where the Agent SDK version builds its HTTP client. Where do I swap it for Bedrock or Vertex?**

You won't find one, because the Agent SDK runtimes in commerce-agents construct no HTTP client. The `claude-agent-sdk` package starts the Claude Code CLI, and that CLI chooses the deployment platform by reading its environment variables. Moving to AWS Bedrock, GCP Vertex AI, Microsoft Foundry or an in-house gateway is therefore a matter of setting variables such as `CLAUDE_CODE_USE_BEDROCK=1` or `ANTHROPIC_BASE_URL`. The Messages API runtimes in the same repository work differently: `ShoppingAgent` and `MerchantAgent` accept an optional `client` argument for that purpose.